# How to Order a Zoom Video SDK Session in Unity, from Setup to Cleanup

These steps follow the Video SDK Unity 5-Minute Preflight Runbook, part of the partner-built Zoom plugin in Anthropic's knowledge-work-plugins repository.

**Before any join**

Keep the Video SDK app credentials (SDK Key/Secret) on the server. Have the backend generate the session JWT, the token used for the session. Resolve `sessionName`, `userName` and the role type ahead of the join.

**Run the lifecycle in this order**

1. Initialize the SDK client or context, and register event listeners.
2. Generate or fetch the session token from the backend.
3. Join the session and establish media streams.
4. Handle participant, media and control events while the session is active.

Listener registration belongs to the first step, so it happens ahead of both the token request and the join.

**While the session is active**

The runbook gives three rules for events and state. Key participant state by user and session IDs. Reconcile the subscribe and unsubscribe transitions for video, audio and share streams. Treat reconnect events and device-change events as first-class state transitions.

**When the session is over**

Leave or end the session, and release helper and client resources. Remove the listeners too, which avoids duplicate callbacks when the app rejoins.

**Before a deployment update**

The runbook groups one more item with cleanup: check SDK version compatibility again before deploying an update.